**Q: Is there anything for Cowork that keeps an eye on regulators for a legal team?**

The Regulatory Legal plugin for Claude Cowork does that. It watches regulatory feeds, diffs new rules against your policy library, tracks comment deadlines and open gaps, and writes a digest for your team to read on Monday morning.

The plugin ships with regulatory-change skills as a starting point, including `/policy-diff`, `/reg-feed-watcher` and `/cold-start-interview`. It is one of twelve practice-area plugins for legal teams. If your admin manages plugins, Regulatory Legal may not be available to you yet. In that case you can still ask Claude for a compliance brief with an ordinary prompt.